A reliability engineer has an equipment list from a live maintenance connection and another from an older spreadsheet export. Both list machines, but their identifiers hardly match. She is tempted to combine them.

The data-consolidate skill in Anthropic's Claude for Manufacturing plugin rules that out. When a connector and an export cover the same entity, Claude checks key overlap, meaning how many identifiers the two share, before joining them. Zero or low overlap means that they are not two views of one system.

Claude then asks which source is authoritative, or reads the *Source of truth* line in the plant profile. It joins only that source and sets the other aside by name. Two outcomes are forbidden: merging the two, and reporting every record of one as unmatched against the other. The engineer's dataset would use one list, with the excluded list named.